**Worked example: reading three rows of a project and tag report**

An admin groups a Usage and Cost Analytics API report on Claude Platform by both project and one project tag. The feature is in beta (header `analytics-usage-cost-2026-08-24`). Three rows come back.

| Row | Project ID | Tag value |
| --- | --- | --- |
| A | present | present |
| B | present | none |
| C | none | none |

**Row A** has both values, which shows that the grouping worked. Without grouping by `claude_project_id`, that field would be `null` on every row.

**Row B** is usage in a project that had no value for the tag when the usage took place. An upgraded project whose tags weren't copied is one way to get such a row. If the admin changed this project's tag only recently, a report showing no value or the previous value should be checked again later. To see just the rows lacking a tag value, the admin can filter for usage with no value.

**Row C** has no project ID, and in this report such a row never has a tag value. One possible contributor is an engineer running Claude Code or Cowork on their own computer for a project that they can't open. That project might have been deleted, might belong outside the organization, or might be another person's private project, and some of that usage is reported here. Usage outside any project is here too, even from a tagged chat or session.

Rows B and C are both expected, and grouping by the two dimensions together is what lets the admin tell them apart.